# Who Decides What in the MCP Progressive Disclosure Working Group

The Progressive Disclosure Working Group (WG) of the Model Context Protocol (MCP) community studies ways to organize MCP primitives (Tools, Resources, Prompts and Tasks) beyond the protocol's flat lists. Its authority is divided among several parties.

**Decisions the WG Leads make alone.** Meeting logistics and scheduling belong to the WG Leads, and so does the ordering of proposals within the group. The Leads also triage and close SEPs on their own. The SEP process is the route by which the group's recommendations reach the protocol. Two conditions attach to this power: the SEP has to fall within the group's scope, and the Leads have to document their rationale.

**Decisions the group makes together.** Technical design within scope is settled by WG consensus.

**Decisions that reach beyond the group.** The WG cannot approve protocol changes itself, so spec changes pass through additional hands:

| Kind of change | Required path |
| - | - |
| Additive spec change | WG consensus, then Core Maintainer approval |
| Breaking or fundamental spec change | WG consensus, then Core Maintainer approval plus wider review |
| Expansion of the group's scope | Core Maintainer approval |

Consensus comes first for both kinds of spec change, and only the breaking or fundamental kind adds wider review.

**Membership.** Approval of a new WG Member follows a separate path: it rests with WG Member sponsors.